**Known issue: early update notices for Claude Code in package managers**

Claude Code's update notification has a known issue on installations from Homebrew, WinGet, apt, dnf, and apk. Claude Code may tell you about an update before the new version is available in the package manager. If an upgrade fails, such as `brew upgrade claude-code` or `winget upgrade Anthropic.ClaudeCode`, wait and try again later.